In a negotiation-practice simulator, Claude plays a car seller whose lowest acceptable price sits in the system prompt, marked as not to be revealed. The developer condenses long sessions and plans to display each summary to the trainee as a recap.

The summaries come from on-demand compaction (Claude API beta, header `compact-2026-09-04`). On Claude Opus 5.6 and Claude Sonnet 5.6, its default prompt tells Claude to omit values that the system prompt or system messages say not to reveal, and to keep the rule protecting each one. It allows the summary to include what the user shared, such as the trainee's own offers.

Custom `instructions` replace the default prompt entirely, so they should repeat those directions. Even then a summary can contain confidential values. The recap screen should therefore not show it, since summaries are not to be displayed to end users.